`for event in stream:` iterates over the stream object that `client.messages.stream()` returns in the Anthropic Python SDK, giving access to each Messages API event. To show Claude's thinking summary and its answer live, the loop keeps the `content_block_delta` events and matches on the delta's type:

```python
for event in stream:
    if event.type == "content_block_delta":
        delta = event.delta
        match delta.type:
            case "thinking_delta":
                print(delta.thinking, end="", flush=True)
            case "text_delta":
                print(delta.text, end="", flush=True)
```

The summary is read from `delta.thinking` and the answer from `delta.text`. Many models omit the summary by default, so the request sets `display: "summarized"` in `thinking`.